After weeks of uploading reports for Claude to read, a Rust service may need to review what it has stored in the Files API and clear out old entries. The Anthropic Rust SDK covers this on the same `client.files()` handle that performs `upload` and `download`. To see the files, call `list`; to look up one file's metadata, call `retrieve_metadata`; to remove a file, call `delete`.